The interaction map is a structure built during the configuration interaction audit in the Claude Security plugin for Claude Code. It links two configuration options only where the code itself connects them, and five kinds of connection qualify. A predicate may reference both options. A normalization write may let one option's value rewrite the other's. A read site of one option may be reachable only under a value of the other. The two may share an enforcement point (where a security check executes) or a protected resource. Finally, one logical setting may be writable from multiple sources through precedence.